**Q: New to the admin side of Claude. How do I see which plugins people in my organization install and how much they get used?**

The Claude platform's beta organization Analytics API has an endpoint for this, called Get Plugin Usage:

```
GET /v1/organizations/analytics/plugins
```

It returns per-plugin usage covering two things, installs and invocations, so one endpoint addresses both halves of your question. The data is for a given day, and the response is paginated. Plugins have their own path, separate from connectors (`/v1/organizations/analytics/connectors`) and skills (`/v1/organizations/analytics/skills`), which are reported by their own endpoints in the same API.